**Preparing slides for a nonprofit board meeting**

A board meeting calls for slides, and a nonprofit that has already written its impact report with Claude can reuse that work. In a follow-up message, the program director can ask for a deck of a set length, 10 slides for instance, that opens with impact, relies heavily on visuals and carries little text. The key data points stay in, while story and achievement take priority. Claude delivers this by converting the report into a PowerPoint presentation.